Midway through a coding session, a user grants an agent permission to use a tool it did not have before. If the agent runs on a Claude API model with preserved thinking (for example Opus 5.5+ or Claude Mythos 5.2), whose earlier reasoning is tied to the recorded tool set, two steps on that turn keep the reasoning intact. First, the new definition goes at the end of `tools` with `defer_loading: true`, never as a regular tool. Second, an appended `role: "system"` message following a user message announces it. The announcing block is `tool_addition`, under beta `mid-conversation-tool-changes-2026-07-01`.